**Create Federation Issuer and List Federation Issuers**

Create Federation Issuer and List Federation Issuers are beta endpoints of the Claude API at the same path. The `POST` form creates a federation issuer, and the `GET` form lists federation issuers:

```
POST /v1/organizations/federation_issuers
GET /v1/organizations/federation_issuers
```

Both require an OAuth access token with the `org:admin` scope, obtained from `ant auth login --scope org:admin` or a workload identity federation rule. Admin API keys are not accepted.